`API Error: No response from API` in Claude Code means a streaming request and its retry both got no response headers in time. The first remedy is to send the message again. Your original message remains in the conversation, so for a long prompt it is enough to type:

```text
try again
```

If the same error comes back, treat it as a network or proxy problem.